**Q: How do I keep a Claude itinerary current and stop it from cramming in more than a day can hold?**

Put two explicit requests in your prompt. First, ask Claude to search the web for current recommendations. Second, request realistic timing built around actual distances and the way you will move through the day. A sentence like this covers both: "Research current recommendations and build a realistic 5-day itinerary with actual walking times, meal schedules, and weather considerations." The search request points Claude at up-to-date information about your destination, and the timing request ties the schedule to how far apart the stops really are.